**Why write brand-new prompts for the last test of my Agent Skill's description? I already have a whole file of labeled queries, so rerunning those should prove the same thing.**

It won't. Your existing queries took part in the optimization: failures in the train set guided your revisions, and the pass rate on the validation set picked the winning iteration. The risk you want to rule out is overfitting, where the `description` in `SKILL.md` works for those particular phrasings and fails on new ones.

Queries written afterward were never part of that process, and that is why they give an honest reading of whether the description generalizes. You only need 5-10 of them, some that should trigger the skill and some that shouldn't, run through the same eval script.